The Revyl plugin for Claude, which browses Revyl Atlas (a team's shared record of app behavior) and runs live iOS and Android cloud devices, provides six tools. Its Claude marketplace listing names them as follows:

```
list_apps
list_device_sessions
open_revyl_workspace
screenshot
start_device_session
stop_device_session
```

Three of the six names refer to device sessions: one for listing them, one for starting and one for stopping.